**Troubleshooting downloads from the Claude Files API in Python**

These entries cover `client.files.download` in the Anthropic Python SDK, version 0.124.0 or later. The Files API is out of beta and takes no beta header; it is unavailable on Amazon Bedrock and Google Vertex AI.

**Problem: a file sent with `client.files.upload` can't be fetched back.**
User-uploaded files are not downloadable. The Files API allows downloads only for files produced by the code execution tool or by skills. Check where the file came from: if your own code uploaded it, use the original copy. An uploaded file can still be referenced in messages by its `file_id`.

**Problem: the download call ran, but nothing appeared on disk.**
Fetching and saving are two steps. `download` returns an object, and its `write_to_file` method stores the content under the path you give:

```python
import anthropic

client = anthropic.Anthropic()

file_content = client.files.download("file_011CNha8iCJcU1wXNR6q4V8w")
file_content.write_to_file("output.txt")
```

**Problem: the variable holds a method instead of the file's text.**
Look for missing parentheses. Both `text` and `read` on the downloaded object are methods, so `file_content.text` names the method without running it.

```python
file_content = client.files.download("file_011CNha8iCJcU1wXNR6q4V8w")
body = file_content.text      # wrong: never called
body = file_content.text()    # right: the content as text
```

**Problem: the program needs raw bytes, with no temporary file.**
Skip `write_to_file` and call `read()`, which hands back the content as bytes in memory:

```python
file_content = client.files.download("file_011CNha8iCJcU1wXNR6q4V8w")
raw = file_content.read()
```